No credit card is needed for the free plan that gives a government seller RFP search, signal search and limited contact lookups from inside Claude; an RFP is a request for proposals. Paid plans are where vendor spend, contracts, nearby agencies, digest workspaces and alerts are found. An account is required in either case. These are the terms stated for Civic IQ, the Claude marketplace listing for selling to US state and local government.